**What happens with files outside the allowed roots in Claude Desktop on 3P?**

The roots are the paths an administrator lists in `allowedWorkspaceFolders` in the managed configuration of Claude Desktop on third-party (3P). In the Claude tab, folders outside those roots can't be attached. In Code sessions, Claude's file tools can't open files outside them, with two exceptions: plugin files and, in a local session, Claude Code's own plan files. That limit covers file tools. A Code session's shell commands are confined only by the Code sandbox, which doesn't apply on Windows devices or on hosts without the sandbox dependencies. Local MCP servers run as the user and aren't limited by the allowlist.